A bookkeeper curious about automation wants to watch the agent in Anthropic's computer-use-best-practices demo do something, but he is uneasy about seeing his cursor move on its own during the first attempt.

The demo's `first-run` skill in the claude-quickstarts repository, a set of instructions for Claude, begins with a safe task. It sets `CU_ENABLE_COMPUTER_USE_TOOLS=false` before the command:

```bash
CU_ENABLE_COMPUTER_USE_TOOLS=false python -m computer_use \
  "Navigate to https://en.wikipedia.org/wiki/Special:Random three times, \
   take a screenshot each time, then summarize what you saw."
```

This task uses only the headless browser tool, a browser with no visible window, so nothing on the screen moves. The model is asked to visit Wikipedia's random-page address three times, take a screenshot each time, and summarize what it saw. The demo's README still strongly discourages running the agent outside a virtual machine.